**Running the hosted GitHub example agent against your own server**

Two server-side changes come before the example agent from the hosted Managed Agents GitHub guide runs on a self-hosted Claude Managed Agents server. The first applies to any work in a Git repository, and it consists of allowing the Git host in the server's settings. The second is particular to that example agent: the allowlist for MCP servers has to include `api.githubcopilot.com`.